**What should I send Anthropic when a Managed Agents call fails?**

*One of my requests errored and I want to report it. I was going to paste the error message text and call it done. Anything else worth including?*

Add the `request_id`. Error bodies from Claude Managed Agents (beta) endpoints carry it as a top-level field next to `type` and `error`, and Anthropic uses it to trace the request end-to-end:

```json
{
  "type": "error",
  "error": {
    "type": "invalid_request_error",
    "message": "Description of what went wrong"
  },
  "request_id": "req_011CRv1W3XQ8XpFikNYG7RnE"
}
```

For this response, you would quote `req_011CRv1W3XQ8XpFikNYG7RnE` in your report. Logging that field on failures keeps it available when you need it.